Unscheduled overtime is the usual explanation when a machine's run time comes out greater than its planned production time, since the machine ran hours it was never scheduled for. The result can be availability, one of the three OEE components, above 100%. Claude is told to report the condition. This guidance, worded as "Usually unscheduled overtime. Report it", sits among the pre-reporting sanity checks in the OEE reference of Claude for Manufacturing's daily-production-report skill.